Suppose a shell script calls Claude Fable 5.2 and adds the beta `fallbacks` parameter, which makes the Claude API re-run a declined request on another model. The parameter is unavailable on Amazon Bedrock, Vertex AI and Microsoft Foundry, and the Batches API rejects it. Because it is a beta feature, the three usual headers (`Content-Type`, `x-api-key`, `anthropic-version`) are not enough, and the script adds a fourth containing the feature's beta ID. Beta features over raw HTTP get their IDs through that header, `anthropic-beta`.

```bash
curl https://api.anthropic.com/v1/messages \
  -H "Content-Type: application/json" \
  -H "x-api-key: $ANTHROPIC_API_KEY" \
  -H "anthropic-version: 2026-10-21" \
  -H "anthropic-beta: server-side-fallback-2026-07-01" \
  -d '{
    "model": "claude-fable-5-2",
    "max_tokens": 16000,
    "fallbacks": [{"model": "claude-opus-4-8"}],
    "messages": [{"role": "user", "content": "Hello"}]
  }'
```